**I sum the usage from every assistant message in my Claude Agent SDK app, and the token totals look way too high whenever Claude calls a bunch of tools at once. Bug?**

That's double-counting in your loop. When Claude uses multiple tools in a single turn, the assistant messages from that turn all share one ID and the same usage. Four such messages represent one set of tokens, so they must be counted once.

Deduplicate on the message ID: `message.message.id` in TypeScript, `message.message_id` in Python. In TypeScript:

```typescript
const seen = new Set<string>();
let inputTokens = 0;

// for each assistant message:
if (!seen.has(message.message.id)) {
  seen.add(message.message.id);
  inputTokens += message.message.usage.input_tokens;
}
```